**A forecast that learns growth that never happened**

A cosmetics brand's analyst fits a trend line to late-2026 connector activity to project next year's Cowork adoption. The line climbs steeply. The brand runs Cowork sessions in the cloud, in Anthropic-managed environments.

Two counting changes in the Claude Enterprise Analytics API fall inside that window, and both raise numbers with no change in use:

- On November 9, 2026, `connectors_used_count` in user activity rises, because earlier dates leave out most cloud-session connector calls.
- On December 14, 2026, `distinct_connectors_used_count` in user activity can rise, along with each connector's `distinct_user_count` and `unclassified_call_count` in connector usage. Earlier dates leave out most connector use in cloud sessions.

Earlier dates are not restated, so totals from before and after each date should not be compared. The analyst should fit `connectors_used_count` only on dates from November 9 onward, and the other three only from December 14 onward.